Over a long weekend, someone at an e-commerce shop turned off the encryption key used by the Claude Platform workspace that writes product descriptions. On Tuesday the developer turns it back on and expects everything to resume exactly where it stopped.

Most of it does. With customer-managed encryption keys (CMEK), which you hold in your own key management service, re-enabling a disabled key brings back access to the data it protects. Restoring Anthropic's access after revoking it has the same effect.

Two limits apply. Requests that failed while the key was disabled aren't retried, so the shop has to find the products whose descriptions failed and send those requests again. Disabling the key also doesn't pause retention periods: they kept running through the weekend, and those days count toward them.